A developer is building a bookkeeping assistant on Claude Managed Agents, which is in beta under the header `managed-agents-2026-04-01`. The agent runs a helper script in its cloud sandbox, and that script calls the Claude API. The same API key works from the developer's laptop, yet inside the sandbox some requests come back as errors.

The environment's networking mode explains the difference. This sandbox uses `limited` networking, and certain Claude API calls made by code in a `limited` cloud sandbox fail with a 400, 403 or 404 status. The 400 and 403 restriction errors occur even when the key is valid. For those errors, the fix is to move the failing calls out of the sandbox, so that code running somewhere else makes them.